Two questions sit on a finance director's desk before the annual budget review. First, which vendors are other companies adopting, what are they paying, and are they switching away? Second, how much are businesses putting into AI?

Both questions map onto parts of Ramp Data, which Claude users can reach through the Ramp Data MCP, a plugin in the Claude marketplace. Ramp Rate is the part that covers vendor adoption, pricing, and switching trends, so it fits the first question. The AI Index covers how businesses are spending on AI, so it fits the second. The director adds Ramp Data to Claude from its marketplace page and turns to Ramp Rate for the vendor comparison and to the AI Index for the AI spending picture.